A personal laptop is not an acceptable way into a workspace that holds Red Team Access in Anthropic's Cyber Verification Program. The device has to be under the customer's control, and its operating system has to be updated automatically or on a regular schedule. Every Approved User (each person approved to use the grant) is bound by this rule, named Managed Devices. A government entity can meet it through a FISMA Authority to Operate with an annual independent Inspector General assessment against NIST SP 800-53, or through an equivalent national scheme.